A property-management developer named Luis gives each building its own set of agent notes. Two buildings are both called "Riverside Court", and he has started appending random suffixes for fear of a clash.

He can drop the suffixes. In the Claude API, those notes live in a memory store, a named container for agent memories created through the beta endpoint `POST /v1/memory_stores`. The store's `name` doesn't have to be unique in a workspace, so two stores may both be called "Riverside Court". Each store has its own unique `id`, in the form `memstore_...`.

The `name` is a human-readable string with two rules: it must be 1 to 255 characters long, and it can't contain control characters. Luis should check both when he fills it from imported building records.